**Q: Running several datasource queries through Grafana's API takes one HTTP request per query, doesn't it?**

No, several queries with different `refId`s run in one call to `POST /api/ds/query`. The grafana-api skill in Anthropic's claude-tag-plugins repository shows the body like this:

```
{
  "from": "1700000000000",
  "to": "now",
  "queries": [
    { "refId": "A", "datasource": {"uid": "<uid>"}, "intervalMs": 30000, "maxDataPoints": 500,
      ... per-datasource fields ... }
  ]
}
```

The `from` and `to` bounds take a millisecond epoch as a string or an int, and relative values like `now-1h` also work. Each entry in `queries` carries a `refId` that identifies the query, a `datasource` object holding the UID, `intervalMs`, `maxDataPoints`, and the fields specific to that datasource type.